A graduate student named Tobias keeps a spreadsheet of the tools he uses, with a column noting how each company's user agreement changed over time. For Anthropic he has a blank row and a date, April 15, 2024, but no notes.

Anthropic's summary of the Consumer Terms of Service update effective on that date listed four key changes, which Tobias can copy into his row:

1. Enhanced clarity, meaning the terms were reorganized and simplified.
2. An updated definition of "Providers".
3. Clarified terms about software updates.
4. Clarified terms about open source software.

These four items were described as the key changes, in a summary. For the exact wording behind each one, Tobias should read the Consumer Terms of Service in full, which is what Anthropic encourages.